**Timeline of one emoji GIF built with slack-gif-creator**

This illustrative storyboard follows a star through a Slack emoji GIF, using techniques from the slack-gif-creator skill in Anthropic's anthropics/skills GitHub repository. The skill advises keeping emoji GIFs under 3 seconds.

**Opening: the star slides in.** Its start position lies outside the frame bounds and its end position is the target location. The skill's `interpolate()` function, from `core.easing`, computes smooth motion between them. Choosing `easing='ease_out'` brings the star to a smooth stop, and `easing='back_out'` makes it overshoot.

**Middle: the star pulses.** Its size varies rhythmically between 0.8 and 1.2 of the base size, following `math.sin(t * frequency * 2 * math.pi)`, where `t` is progress through the motion. Adjusting the wave to give two quick pulses and then a pause would make it a heartbeat.

**Climax: the star bursts.** Particles are generated with random angles and velocities, and each one is updated with its own velocity plus gravity:

```python
x += vx
y += vy
vy += gravity_constant
```

**Close: everything disappears.** The particles fade over time as their alpha (opacity) is reduced. The skill's general fade technique takes alpha from 1 to 0 to fade out and from 0 to 1 to fade in, either by adjusting the alpha channel of an RGBA image or with PIL's `Image.blend(image1, image2, alpha)`.

**Afterward: the user asks for a smaller file.** That request is the condition for the skill's optimization strategies. With `builder` as the `GIFBuilder` that holds the frames, maximum optimization for an emoji is:

```python
builder.save('emoji.gif', num_colors=48, optimize_for_emoji=True, remove_duplicates=True)
```